A release manager for a mobile banking app reviews each shell command that the build agent proposes. She leaves one pending over lunch, assuming that the shell will look the same when she approves it.

With async tools in Claude Managed Agents (beta), that assumption doesn't hold. A call whose `evaluated_permission` is `ask` waits for a `user.tool_confirmation` event, but a call that waits on the client doesn't stop the agent's other work. An approval holds one call. For a `bash` call, this means that the shell's state can change between the moment the call appears and the moment it is confirmed. A client that confirms `bash` calls has to expect this, and its review screen shouldn't present the shell as paused. She should judge the command knowing that it may run against a different state than the one she saw first.